**Q: I set `options.env` to one variable in the Claude Agent SDK for TypeScript, expecting it to merge with my environment. After an upgrade, the subprocess lost everything else. I thought it was an overlay?**

It was, briefly. Version 0.2.111 of the Claude Agent SDK for TypeScript changed `options.env` to overlay the inherited `process.env`. Version 0.2.113 reverted that in a breaking change, so `options.env` once again replaced `process.env` for the Claude Code CLI subprocess. An object with a single variable therefore becomes the whole environment you pass.

To add or override individual variables while keeping the rest, spread `process.env` yourself:

```ts
env: { ...process.env, MY_VAR: "x" }
```

Code written against the 0.2.111 overlay behavior needs this change when it moves to 0.2.113.